**Q: Once the Zoom Probe SDK is initialized, which calls deal with audio and video permission and the user's devices?**

Two calls make up the permissions-and-devices step, which is the second step in the lifecycle laid out by the probe-sdk skill of the Zoom plugin for Claude (partner-built, in the anthropics/knowledge-work-plugins repository):

```js
requestMediaDevicePermission({ audio: true, video: true })
requestMediaDevices()
```

The first call requests media device permission, and the form that the skill shows sets both `audio` and `video` to `true`. The second call requests the media devices and takes no arguments in the form shown. This step comes after initialization with `new Prober()` and before the targeted audio and video diagnostics.